**From a typed message to numbers: tokens and embeddings in language models such as Claude**

A message typed to Claude does not reach the model as the letters on the screen. It passes through two conversions first.

The first conversion is tokenization. Take the string "Hi!". A program could hand it over unchanged, split it into the characters `['H', 'i', '!']`, or map each character to a standard number, `[ 72, 105, 33 ]`. Language models use none of these three approaches. They do receive a list of numbers, but each number stands for a chunk of text and comes from a vocabulary that the model learned, not from a fixed character table. A chunk of text together with its numerical ID is called a token.

The second conversion turns each token into an embedding, which is a multi-dimensional score. Those scores place the token as a point in space, and tokens with similar meanings land near each other. "Cat" and "kitten" end up close together even when their IDs are far apart in the vocabulary.

An illustration of the whole path:

```
text:        "Hi"
token:       [ 13347 ]
embedding:   [ 0.12, -0.48, 0.91, …, 0.07 ]
```

The ellipsis hides a lot of numbers, because an embedding in a large language model (LLM) has thousands of dimensions. How many depends on the model; among open-weight models, 4,096 is a common size. The information held in these numbers plays a large part in how a language model makes sense of its input and picks its output.